Soil readings, planting dates and each farmer's preferred units are what an agritech developer wants her crop-advice agent to recall next season. She builds on Claude Models on Google Cloud (Anthropic managed), and some of her sessions run on infrastructure that her company hosts.

Claude Managed Agents provides this recall through memory stores, which keep information after a session ends. On her platform they are in beta for all models, with two constraints.

First, memory stores aren't supported for sessions on self-hosted environments. Her self-hosted sessions can't draw on stored farm history, so the work that depends on it has to run on an environment that isn't self-hosted.

Second, each memory store call needs the `agent-memory-2026-07-22` beta header without `managed-agents-2026-04-01` beside it. If both are sent on the same memory store call, the response is a 400 error.